**What happens to connected apps and custom connectors when a personal Claude account moves into our Claude Enterprise organization through a domain claim?**

The authorizations are revoked. Once a member's personal account migrates under a domain claim (the step that brings accounts on your email domain into your organization), its connected apps are no longer authorized. The member reconnects each app from the new organization account and re-adds any custom connectors there. Both actions are subject to your organization's policy. This applies whether the member brings conversations and projects along or starts fresh, so mention it in the notice you send before initiating the claim.